**One widget per tool (build-mcp-app)**

"One widget per tool" is a design rule in the build-mcp-app skill, part of the mcp-server-dev plugin in Anthropic's claude-plugins-official repository. It applies to MCP apps, which are MCP servers that also serve interactive UI components, called widgets, rendered inline in chat. The rule asks developers to resist building a single mega-widget that does everything. Each tool should instead map to one focused widget and one clear result shape. The skill's stated reason is that Claude reasons about tools built this way far better.